An infrastructure engineer at an e-commerce marketplace tries to permanently remove an old object version under `slab/` in the Amazon S3 bucket used by his Claude workspace. Even his administrator role is denied, and he wonders whether Anthropic's roles have a power that his lacks.

They don't. In customer-owned storage for Enterprise Frontier Safeguards (EFS, in beta), the bucket policy has a statement named `NobodyHardDeletesSlabVersions`. It denies `s3:DeleteObjectVersion` under `slab/` to every person and every role, including Anthropic's. The lifecycle rules are the only thing left that can permanently delete a version there.

The protection depends on two conditions: versioning stays on, and the statement stays in the bucket policy. Anthropic's roles can't alter the bucket policy, the versioning setting or the lifecycle rules. The engineer should keep both conditions in place and let the lifecycle rules clear old versions.